**How the Claude PHP SDK client picks its credential**

In the Anthropic PHP SDK release for Claude API version `2026-10-21`, `Anthropic\Client` holds a single credential. Three constructor arguments can supply it: `apiKey`, `authToken`, and `credentials`. The outcome depends on how many of them you pass.

*More than one.* The constructor throws `\InvalidArgumentException`. The count treats only `null` as absent. An empty string is a passed value, so `new Client(apiKey: '')` builds a client that sends no credential.

*Exactly one.* That argument is used, and neither the environment nor a profile on disk is read for a credential. On a machine where `ANTHROPIC_API_KEY` is set, `new Client(authToken: $token)` sends the token alone. Earlier releases sent the environment's key along with it.

*None.* The client goes through this list and takes the first entry that is set:

1. `ANTHROPIC_API_KEY`
2. `ANTHROPIC_AUTH_TOKEN`
3. the profile named by `ANTHROPIC_PROFILE`
4. the workload identity federation variables
5. the active profile on disk

The active profile is the one that the `active_config` file names, or `default` otherwise.

Three details of this lookup differ from earlier PHP releases. Those releases tried the active profile ahead of the federation variables. They used no profile when `active_config` was absent. They also skipped an `ANTHROPIC_PROFILE` that pointed at a missing or invalid profile, a case in which `new Client()` now throws `Anthropic\Core\Exceptions\AnthropicException`. A host that has both federation variables and an active profile therefore switches to the federation variables after the upgrade.